Readers who receive a Claude API spending analysis need a way to tell whether its rates and savings figures were looked up. That visibility comes from a fetch record inside the cost report: the names of the Anthropic pages retrieved (Pricing and Cost Optimization, for instance) and the time of retrieval. Individual figures then carry their own citation, naming the page that supplied them. Failures are part of the record too, so a Pricing page that couldn't be loaded is reported as a failed fetch.